Fatima's helpdesk application creates a database row before each Claude run, and she wants the conversation's identifier known at that moment instead of finding out what was generated afterwards. Her first idea is to reuse ticket numbers such as `T-4471`.

The Python Agent SDK lets her pick the identifier with `session_id` in `ClaudeAgentOptions`. It defaults to `None`, which leaves the ID auto-generated. The value must be a valid UUID, so the ticket number won't do; she generates a UUID and stores it beside the ticket.

```python
import uuid
from claude_agent_sdk import ClaudeAgentOptions

new_id = str(uuid.uuid4())
options = ClaudeAgentOptions(session_id=new_id)
```

A second rule matters for follow-up runs: `session_id` can't be combined with `continue_conversation` or `resume` unless `fork_session` is also set. To pair `resume` with a chosen ID, Fatima adds `fork_session=True`.